Warehouse supervisors want to type "where is the pallet for order 4417?" and get an answer. The information already exists in a shipment database, an internal routing API and a folder of manifests, but none of those systems accepts a sentence as input.

Tool use in the Claude API is the bridge between natural-language requests and the existing systems that fulfill them, including databases, internal APIs and filesystems. The developer writes a tool schema for each operation, such as looking up a shipment, and sends the schemas in the `tools` array.

Claude reads the supervisor's question and chooses which tool to call, returning a `tool_use` block with JSON arguments. The application runs the query or HTTP call and sends back a `tool_result` block. Claude never receives the implementation, only the schema and the returned result.